**Q: Ireland's DPC has no feed in the reg-feed-watcher catalog, so I figured it's low priority and I can skip it. Fair?**

The catalog takes the opposite view. The Regulatory Source Catalog for the reg-feed-watcher skill in Anthropic's claude-for-legal regulatory-legal plugin describes Ireland's DPC as the lead data protection authority (DPA) for most US tech firms and calls it a critical source for GDPR enforcement against US companies. Its news page, `https://www.dataprotection.ie/en/news-media/latest-news`, covers inquiries, decisions and guidance. The page is HTML, and no public RSS was located for it when URLs were verified in May 2026. Rather than dropping the DPC, the catalog says it is worth a change-detection setup, which watches the page for updates, or an email subscription.